Asana, ClickHouse, Factory, Gumloop, Harness, Higgsfield AI, Kilo Code, Linear, Major, Mintlify, Omni, OpenArt, Niteshift, Railway, Ramp, Runlayer, Tessera, Tines and Warp share one thing in Anthropic's November 17, 2026 announcement. Anthropic named these 19 among the platforms that, on that day, supported the Claude Platform's new beta feature for billing end customers directly, linked billing.